A catering company's rollout report claims "48 kitchens newly enabled", although about half of those Slack channels already had Claude settings. The script counts every successful response as a fresh setup.

Set Up Slack Channel, in the beta Claude Tag API for Claude Enterprise organizations only, answers `200` whether it creates the channel's settings record or finds one in place. The request identifies the channel by Slack's own workspace and channel IDs, both required. For a channel that is already set up, it returns that channel, applies the settings in the request, and leaves every other setting unchanged.

The status code therefore can't separate new from existing. For an accurate count, the script calls List Slack Channels first with `slack_workspace_id` and `slack_channel_id`: one item means that the channel was already set up. Any settings that the script sends also reach those existing channels.